**Proxy and gateway sticky routing under SEP-2567**

Proxy or gateway sticky routing, which directs requests to an upstream by session ID, accounted for 0.7% of the 1000 open source Model Context Protocol (MCP) server repos surveyed in SEP-2567 (created 2026-03-11). The proposal removes sessions and identifies gateways that spawn one upstream per session as the hardest-hit category. Such gateways need a designed replacement; a mechanical edit is not enough.